`found`, as the value of `sensitivity_labels.type` in an Inference hooks file frame (Claude Enterprise, file checks in beta), means that `labels` lists the Microsoft Purview sensitivity labels Anthropic found in the upload, up to 16 of them. A file frame is the message that the organization's AI security server receives for a covered file. The server compares each `label_id` with the GUIDs of the labels its rule blocks and denies on a match. Because a file names only the label that was applied, the blocked GUIDs must cover each sublabel too.